**Self-test: four schedule questions for Claude Managed Agents**

These questions concern scheduled deployments in Claude Managed Agents (beta header `managed-agents-2026-04-01`). A scheduled deployment creates a new agent session each time its cron schedule fires.

*1. What does `"30 6 1 * *"` mean as a deployment's `expression`?*

Read the five fields left to right as `minute hour day-of-month month day-of-week`, which is standard POSIX cron. Minute 30, hour 6 and day 1 give 6:30 AM on the first of every month. Which 6:30 AM is meant depends on the separate `timezone` field, which takes an IANA identifier such as `"America/Los_Angeles"`.

*2. A deployment uses `"0 20 * * *"` in `America/New_York`. Must the expression be edited when New York moves from EST to EDT?*

No edit is needed. Matching is done against the literal wall clock, so the job fires at 8:00 PM local time in both halves of the year. Only the changeover days are special: a time such as 2 AM that is missing on the spring-forward day is skipped, and a time that happens twice on the fall-back day triggers two firings.

*3. An hourly deployment lists 14:00 as its next entry in `schedule.upcoming_runs_at`. At 14:06 no session exists. Is it broken?*

Not necessarily. Firing is jittered to spread load, and for an hourly schedule the delay can reach 9 minutes. A downstream deadline that assumes the listed timestamp would raise false alarms.

*4. A plan calls for 1,200 deployments in one organization. Does it fit?*

It exceeds the ceiling of 1000 scheduled deployments per organization. Going higher requires contacting Anthropic support.